**Q: Checking my reading of the privacy-legal plugin's escalation table: a suspected breach goes up the chain every time, with no threshold?**

That reading is right. In the escalation table of the practice profile template, which belongs to the privacy-legal plugin in Anthropic's claude-for-legal repository, two issue types have "Always" in the "When" column and only a dash under "Handle at".

A suspected breach is escalated immediately to Security, the user and the GC (general counsel). Regulator contact is escalated immediately to the GC and the user. The other three rows of the table, which cover routine data subject access requests, customer data processing agreement negotiations and assessments of high-risk processing, escalate under listed conditions.